The terminal output of an astronomy club's observation planner is littered with lines that read "Update:" followed by nothing. The Python script prints a prefix for every thinking block that `claude-opus-5-5` returns.

The request sets `thinking.display` to `"updates"` and sends the `thinking-display-updates-2026-08-18` beta, which this beta setting requires. In that mode, the Messages API fills in progress updates, Claude's short notes between tool calls, and leaves reasoning blocks empty. The blank lines come from empty thinking blocks.

A guard on the `match` case skips them:

```python
for block in response.content:
    match block.type:
        case "thinking" if block.thinking:
            print(f"Update: {block.thinking}")
        case "tool_use":
            print(f"Tool call: {block.name}")
        case "text":
            print(block.text)
```

The first case runs only when `block.thinking` has text. The second prints the tool's name, and the third catches short remarks that Claude writes as text blocks instead of updates.